A certificate error can look like a blocked connection, but when you test the NetworkPolicy of Claude Code's self-hosted Agent Proxy it means the opposite: traffic from the proxy's container reached the host. If the host that answered is the pod's own Kubernetes node, the network plugin may be the cause, since some plugins permit that path, and its settings need review. The test targets an HTTPS port known to be open, for example the node's port `10250`, and the command run in the container is `curl --noproxy '*' --connect-timeout 5`.